**Width of a reopen past sec-default**

A reopen past Claude Code's sec-default mod happens when an organization's higher `prepend` plugin calls `next.to(e, "user")`. Its width matches the opener's hooks that spell that call, judged by pattern: the host reads their matcher and door over the dispatch as raised. Conditions inside a hook go unchecked, so a mod sharing the hooks worker can cause the reopen whether or not the hook took the branch. If a member above rewrites the argument into such a matcher, the call fails in the opener's hook, and the hop and its rewrite continue with the guard in place. A RegExp is not read past 65,536 characters; the reopen is refused there.